The output template of the design-critique skill, in Anthropic's Design plugin (anthropics/knowledge-work-plugins), is a Markdown report. Its headings run in this order:

```markdown
## Design Critique: [Design Name]

### Overall Impression
### Usability
### Visual Hierarchy
### Consistency
### Accessibility
### What Works Well
### Priority Recommendations
```

Overall Impression holds a 1-2 sentence first reaction. Priority Recommendations lists three ranked changes, beginning with the most impactful one, and each entry gives why and how.